When a single word can close a policy gap, Anthropic's regulatory-legal plugin tells Claude to strike that word rather than the sentence; likewise a sentence is preferred to a paragraph, and a paragraph to a whole section. Parts of the policy unaffected by the gap stay as they are, with no restyling, and an inline comment gives the reason for each change. The `/policy-redraft` skill in anthropics/claude-for-legal calls this principle the smallest-possible edit.